**I'm counting denied tool calls in Claude Code by filtering `claude_code.tool_result` for `decision_source` = `"user_reject"`. The count is always zero. Is my export broken?**

Your export is probably fine; that filter can never match. Claude Code emits the `claude_code.tool_result` OpenTelemetry event only after a tool has run, so a rejected call produces no tool result. For that reason `decision_type` on this event is always `"accept"`. The `decision_source` attribute, which says where the permission decision came from, takes one of four values here: `"config"`, `"hook"`, `"user_permanent"` or `"user_temporary"`. The reject-only sources `"user_abort"` and `"user_reject"` never show up on it. To count rejections, look at Claude Code's tool decision event instead.